A language-learning app builds flashcard decks by asking Claude for JSON through structured outputs. One user taps "generate," sees an empty deck, taps again, and gets a full one. The developer had expected the client library to make that second attempt automatically.

The first response ended with `schema_enforcement_failed`, the stop reason that the Claude API can return on models later than Claude 5.5 when output doesn't match the schema. The Claude SDK doesn't retry a request that stops this way. On the Claude API the response comes back with a 200 status code, and resending is left to the application.

The app should check `stop_reason`, discard the failed response, and send the request again from its own code, since the request is valid and can succeed. If the second attempt also fails, the next check is whether prompt and schema ask for the same keys and values.